A teammate has left, and Hana wants to swap the credential that connects her Kubernetes cluster to Claude Managed Agents. Her draft plan restarts every pod in the namespace, to be safe.

That is more than the job needs. With the `cma-sandboxes` Helm chart, the dispatcher is the only reader of the environment key, so it is the only thing to restart. Hana creates a new key for the same environment in the Console, replaces it in the `cma-environment` Secret and restarts the dispatcher:

```sh
kubectl -n cma create secret generic cma-environment \
  --from-literal=ANTHROPIC_ENVIRONMENT_KEY="$NEW_KEY" \
  --from-literal=ANTHROPIC_ENVIRONMENT_ID="$ENV_ID" \
  --from-literal=ANTHROPIC_BASE_URL="$BASE_URL" \
  --dry-run=client -o yaml | kubectl apply -f -
kubectl -n cma rollout restart deployment/cma-dispatcher
```

She leaves the old key active until the sessions that started under it have gone idle, and revokes it then.